**A wait of one to two minutes on a skills request**

If a Claude API request that builds a complete Excel valuation model with skills seems slow to return, a delay of 1-2 minutes is within what the Claude Cookbook notebook "Building custom Skills for Claude" (published October 15, 2025) tells readers to allow for complex financial models. That estimate accompanies its discounted cash flow example, whose default model is `claude-sonnet-5-5`. The example pairs Anthropic's `xlsx` skill with the notebook's custom skill named the Financial Modeling Suite.